"If you pick the wrong file, just remove it before pressing send and nobody will know." That line appears in a draft staff guide at a hotel chain, and the developer who runs its upload screening flags it as wrong.

The chain has file checks turned on. This beta feature for Claude Enterprise organizations (some can't use it) passes details of claude.ai uploads to the organization's AI security server. The trigger is attaching the file, not sending the message. By the time an employee reconsiders, the server may already hold the file's metadata and sensitivity labels, plus its content if **Send file content** is on.

Organizations should tell members about this timing. The corrected guide says that for covered uploads, a file's details go to the company's server at the moment the file is attached.